Your own access policies and your own audit logging can govern stored prompts and responses when you supply the bucket that holds them. In this arrangement, Anthropic's deletion of the prompts and responses follows promptly after the relevant response is generated and the write to your bucket is done. Bringing your own storage in this way is how the Enterprise Frontier Safeguards (EFS) beta works on Claude Platform on AWS.